Better accuracy is the benefit Anthropic says Claude can bring to insurers, spanning filing accuracy, effective tax rates and recon error rates. The sector's work combines unstructured documents with structured data, and regulated filings account for much of it. Scenario and liability modeling, preparing regulatory filing slides, and reviewing actuarial workbooks are the three examples, not an exhaustive list, given for insurance in the guide "Claude for the financial industry."